Developer API keys and Console Admin API keys are two kinds of key in a Claude Console organization. A Developer API key calls Claude, in one workspace or in several (a workspace is where a request to Claude runs). A Console Admin API key manages the whole organization, and only admins create keys of this kind.